Per-message effort, a beta feature, changes the effort level of Claude Sonnet 5.5 partway through a conversation while keeping the prompt cache. Changing the top-level `effort` value between requests invalidates that cache. A per-message change needs adaptive thinking. It returns a 400 error under `between_tools`, the thinking setting that runs the model without up-front thinking:

```json
{"thinking": {"type": "between_tools"}}
```